"Agent Harness Design: 3 Patterns for Harnessing Claude's Intelligence" is a Claude Platform article that Anthropic published on April 2, 2026. An agent harness is the software scaffolding around a model. The article recommended three patterns for teams whose applications need to keep pace with Claude's evolving intelligence while balancing latency and cost. The first is to use what Claude already knows, the second is to ask what you can stop doing, and the third is to carefully set boundaries with the agent harness.